"It feels much snappier now," writes the maintainer of a board-game rules assistant after reworking its Claude API calls. He wants the release notes to say the assistant got faster.

Under the ground rules of `/claude-api latency-optimize`, a feeling is not enough, and neither is a stopwatch alone. A change is called a win only with two pieces of evidence, both taken on this assistant's own workload. The first is the project's eval, its test of answer quality, showing that quality held. The second is a measurement showing that the wait fell.

If the rules assistant has an eval, he runs it and times the change. If it has none, the rework can still be timed, but it remains a proposal, and every timing is labeled "quality not checked" so that nobody reads the seconds as proof of a finished improvement.